Two bug tickets sit open on a florist's delivery app. In the first, Claude's order summary came back in a shape that the checkout screen could not read. In the second, Claude called the courier-booking function with arguments that the function rejected.

Each ticket maps to one mode of structured outputs, the Claude Platform feature that guarantees schema conformance and launched in beta on November 14, 2025. JSON outputs were meant for structured data responses, which describes the order summary. Strict tool use was meant for validated tool inputs, which describes the courier booking. The deciding question is where the data goes: back to the app as Claude's answer, or into a tool as its input.

At launch, both modes were available for Claude Sonnet 4.5 and Claude Opus 4.1, and they were enabled with the beta header `structured-outputs-2025-11-13`.